Priya, a platform engineer, added her company's proxy address to her repository's project settings for Claude Code. She then tries to sign in to a remote MCP server from the command line, and the sign-in doesn't use the proxy she configured there.

Claude Code does apply the proxy, Certificate Authority (CA), and client certificate variables to the sign-in requests it sends when someone signs in to a remote MCP server. For the `claude mcp login` command, though, the location of those variables matters. They belong in one of three places:

- the shell
- `~/.claude/settings.json`
- a managed settings file

Project settings and local settings are not the place for them. Priya can export the variable in her shell before running `claude mcp login`:

```bash
export HTTPS_PROXY=https://proxy.example.com:8080
```